Quantium's technical teams adopted Claude for coding tasks, and Anthropic's case study on the company reports what followed. The top-performing teams had the majority of their code written by AI, and tasks that previously took days were completed in hours. Adoption was expanding across teams, and Quantium was targeting AI-driven development for the vast majority of all its coding work.